Retry information for a processing failure in Claude Managed Agents (beta) sits one level down, inside a typed error object. A Go or C# developer reads `RetryStatus` on `Error`, and a Java or PHP developer reads `retryStatus` on `error`. The underlying names are `retry_status` and `error`, and the event that delivers them is `session.error`.